A company sells a contract-drafting assistant built on Claude, and law firms type their own instructions into it. Several firms ask whether the company can promise that their requests aren't retained on Anthropic's side.

The fit is offering zero data retention (ZDR) to end customers, meaning the company's own customers. Some companies building on Claude can offer it, and only on certain models. Because the firms prompt the model themselves, the assistant is a promptable offering, and two duties come with that: the company must accept Anthropic's terms, and it must check which end customers are eligible.

The same company also runs a clause tagger where users upload a file and can't direct or prompt the model. For a product like that, the first move is different: the company checks whether it needs the terms at all.